A Sentry internal-integration token is the preferred credential for the Claude Tag Sentry connector, ahead of a user auth token. The reason is that it keeps Claude's access from being tied to a person. This fits how the connector works, since Claude connects to Sentry with its own credential. The token is created in Sentry under Settings → Developer Settings → Internal Integrations.